One consultant model for the whole fleet is the goal at an astronomy-data lab, whose analysis agents range from Claude Haiku 4.5 up to Claude Mythos 5.1. The developer wants a single setting instead of a per-agent table.

The advisor tool (beta header `advisor-tool-2026-03-01`) lets each agent's executor model consult an advisor model mid-generation. Claude Mythos 5.1 (`claude-mythos-5-1`) and Claude Fable 5.1 (`claude-fable-5-1`) are accepted by all executors in the compatibility lists except Claude Fable 5.2 and Claude Mythos 5.2, so either covers this fleet. In Python:

```python
tools = [
    {
        "type": "advisor_20260301",
        "name": "advisor",
        "model": "claude-fable-5-1",
    }
]
```

An agent later moved to Fable 5.2 or Mythos 5.2 would get a `400 invalid_request_error` with this definition and would need `claude-fable-5-2` or `claude-mythos-5-2` as its advisor.